An engineer at a furniture retailer is building an internal dashboard of the services that Claude can reach. One inventory credential comes back flagged `read_only: true`, so she labels it "Claude can only look, not modify stock."

That label is wrong. In the Claude Tag API (beta, Claude Enterprise organizations only), a credential belongs to a Bundle, and its `read_only` flag describes what the API can change about the credential. It does not describe what Claude can do with the credential. When the flag is `true`, the API can read the credential, while an update or delete returns `400` with `credential_read_only`.

A correct dashboard label would be "change or delete this in claude.ai." The flag alone gives her no answer about whether Claude can write to the inventory service.